**Q: I'm new to the Zoom Windows Meeting SDK and have raw video working. How do I get the sound too, and what format will it be in?**

Raw audio arrives as PCM, through its own callbacks rather than the video ones. The Zoom plugin's raw video capture guide sets it up in three steps. Write a class that derives from `IZoomSDKAudioRawDataDelegate`, obtain an `IZoomSDKAudioRawDataHelper*` from `GetAudioRawdataHelper()`, and pass an instance of your class to `subscribe`:

```cpp
class ZoomAudioRawDataDelegate : public IZoomSDKAudioRawDataDelegate {
public:
    void onOneWayAudioRawDataReceived(AudioRawData* data_, uint32_t node_id) override {
        std::cout << "[AUDIO] Received audio from user: " << node_id << std::endl;
    }
    
    void onMixedAudioRawDataReceived(AudioRawData* data_) override {
        SavePCMData(data_);
    }
};

// Subscribe to audio
IZoomSDKAudioRawDataHelper* audioHelper = GetAudioRawdataHelper();
ZoomAudioRawDataDelegate* audioDelegate = new ZoomAudioRawDataDelegate();
audioHelper->subscribe(audioDelegate);
```

Watch the spelling: the function is `GetAudioRawdataHelper()`, with a lowercase "d" in "data".